Imagine sending two requests for enforced settings, one with a mistyped ID that is not a valid UUID and one with the UUID of a real organization belonging to a different parent's tree. Both fail with the same 404 Not Found, as do requests for an unknown organization and requests from a parent without access to the endpoint. That uniform answer means the effective organization settings endpoint of Anthropic's Compliance API does not disclose through a 404 whether an organization exists.